**Q: We set `allowedWorkspaceFolders` for Claude Desktop, so I've been telling my team that a resumed SSH session can only contain files from approved folders. Is that accurate?**

It isn't. When a user resumes a Claude Code session saved on a Linux or macOS SSH host with `/resume` (Claude Desktop 6.28899.6 or later, on Amazon Bedrock), `allowedWorkspaceFolders` applies to the folder that the user picks. It says nothing about where the earlier session went. A session that ran in a terminal isn't bound by that list, so its conversation can hold file contents from elsewhere on the host. Resuming copies that conversation to the device, and those contents come along with it.